**`tool.success`, `tool.error_type` and tool span events**

`tool.success` is a boolean on the Office agents `agent.tool_execution` span that reports the outcome of a tool call. `tool.error_type` is an error classification that is present on failure. The same span carries span events, which are timestamped markers: `tool_init`, `tool_run`, `tool_result` and `tool_error`, the last with an `error_type` attribute. Office agents send these spans to a custom OpenTelemetry collector, a feature of Claude Enterprise organizations and of direct-provider deployments on Amazon Bedrock, Google Vertex AI or a gateway.